Every call that a ferry operator's timetable assistant makes to the Claude API leaves a timestamp in the job queue, yet no token counts were ever stored. The developer would like to know how often a cached system prompt would be reused.

Timestamps are sufficient for an estimate called a TTL walk. The TTL is how long a prompt-cache entry stays alive, and a read refreshes the entry, so only the gap to the previous request matters. Sort the times and count a hit whenever that gap is <= TTL:

```python
def hit_rate(timestamps, ttl_seconds):
    ts = sorted(timestamps)  # seconds
    hits = sum(1 for prev, cur in zip(ts, ts[1:])
               if cur - prev <= ttl_seconds)
    return hits / len(ts)
```

This Python function simulates the cache over the operator's real traffic, including the bursts before each sailing. The output is an estimate and should be reported as one.